**Worked example: matching PicPay's description to its tool names**

The PicPay plugin's listing on the Claude marketplace has a short Portuguese description followed by a list of tools. This exercise sets PicPay's claims beside the identifiers whose names touch the same subjects.

**Step 1: translate the claims.** PicPay says the plugin connects artificial intelligence directly to its core banking. It then writes: "Permita que seus agentes realizem operações, gerenciem cofrinhos e consultem saldos em tempo real, mantendo você sempre no controle com aprovação via celular." This names three activities for a user's agents: performing operations, managing "cofrinhos" (piggy banks) and consulting balances in real time. It also states that approval by mobile phone keeps the user in control.

**Step 2: look for matching names.** For piggy banks, the list includes `piggy_list`. For balances, it includes `balance_account_get`.

**Step 3: note subjects that appear only in the tool list.** Several identifiers name topics beyond those three activities. Statements, bill slips and investments each have one tool:

```
statements_list
bills_slips_list
investments_list
```

Pix has three, whose names refer to contacts, keys and limits:

```
pix_contacts_list
pix_keys_list
pix_limits_get
```

**Result.** Two subjects in PicPay's sentence, piggy banks and balances, correspond to words in tool identifiers. The tool list also names statements, bill slips, investments and Pix, alongside the plugin's card and Open Finance tools. An accurate summary of what PicPay says agents may do keeps the condition of approval on the user's phone.